**My teammate says pointing our Claude Tag channel resource at a different Slack channel takes three Terraform runs. Really? Which change goes where?**

Your teammate is right. A new value in `slack` replaces the `anthropic_beta_claude_tag_slack_channel` resource, and the edits go into three separate applies:

1. Set `deletion_protection = false`. If Claude is on in the old channel, also set `enabled = false`.
2. Put the new channel's Slack IDs in `slack`.
3. Set `deletion_protection = true`, and give `enabled` the value that the new channel needs.

Step 1 can't merge with step 2, because the provider reads `deletion_protection` from state. Step 2 irreversibly removes the old channel from Claude Tag, sessions and memory included. The underlying Claude Tag API is in beta, for Claude Enterprise organizations only.